A reseller of secondhand furniture lists items on several marketplaces, and its TypeScript agent must add product photos to each listing form. Claude completes the text fields but cannot attach the pictures.

Uploads are off by default in the browser toolset, which is in beta in the Anthropic TypeScript SDK. They are turned on by enabling `file_upload` and passing a `BetaNodeFilePolicy`, imported from the `/node` path:

```typescript
import { BetaNodeFilePolicy } from "@anthropic-ai/sdk/helpers/beta/toolsets/node";

const browser = new MyBrowser(backend, {
  configs: { file_upload: { enabled: true } },
  confirm: makeConfirm(),
  urlPolicy,
  filePolicy: new BetaNodeFilePolicy({
    uploadRoots: ["/task/uploads"],
    downloadDir: "/task/downloads",
    exposeDownloadPaths: false
  })
});
```

`MyBrowser` is the team's driver class, and it has to implement `file_upload`. `makeConfirm()` builds their own approval callable, which `file_upload` requires, and `urlPolicy` is their check on `navigate` URLs. Only the photos for the current task belong in `/task/uploads`.